A developer deciding what to try first on a Claude API bill can work through a fixed sequence. It opens with caching (prompt caching, then the 1-hour duration) and continues with input trimming, tool search, and data files through code execution. The Batch API, a prompt audit and a model upgrade follow. Next come lower effort, re-running failures at higher effort, shorter answers and a higher `max_tokens`. The advisor, the orchestrator and fast mode close the list. That sequence is Anthropic's recommended lever order for Claude Platform.